Harvest reports stopped arriving at a vineyard management app because the reporting agent was halted by automated review. The developer has read the finding and wants the agent working before the growers' evening meeting.

The agent runs on self-hosted Claude Managed Agents with risk detection's **Auto-pause** option on, so a check paused it. The pause stopped its running sessions, blocked new ones and ended the sandboxes of all its sessions. To resume it, an administrator opens the agent's page in the console and clicks **Resume**.

Two limits apply. The ended sandboxes don't come back when the agent resumes, so the developer can't count on them for the interrupted reports. The next check can also pause the agent again, which makes it worth reviewing the finding, the evidence and the recommended fix on the **Risk detection** page first.